Directing an attorney's time entirely to the privilege log entries that need thought is the goal behind one of Anthropic's legal skills. The reasoning is that a log contains three kinds of entries, and two of them, the obviously privileged and the obviously not privileged, can be sorted in a first pass. Only the remaining kind requires the lawyer's judgment. The skill built on this division is privilege-log-review, found in the litigation-legal plugin of the claude-for-legal GitHub repository.